An agent at a vineyard was cut off mid-task while placing bottle orders through a supplier's MCP server. The developer plans to restore the database, start the servers and freeze the agent again within five minutes. Is that gap harmless?

Not necessarily. When self-hosted Claude Managed Agents servers start on a restored database, unfinished turns can restart right away, along with their model calls and MCP calls. That happens before an administrator has had the chance to pause anything.

The supplier token is stored as a vault credential. If the agent must not use it even for a few minutes, the developer revokes it at the service that issued it, here the supplier. The revocation comes before the backup is restored, so the token is already dead when the servers come up.